**I decoded the JWT that my EKS pod sends to Anthropic, and its `aud` says `sts.amazonaws.com`. The Claude API keeps denying the exchange. Related?**

Very likely. With Workload Identity Federation (WIF), the most common EKS-side reason for a denied exchange is an `aud` claim that doesn't match the federation rule. The value you see belongs to the default token that IAM roles for service accounts (IRSA) injects, and that token is meant for AWS API calls. Project a second token for the Anthropic exchange:

```yaml
volumes:
  - name: anthropic-token
    projected:
      sources:
        - serviceAccountToken:
            audience: https://api.anthropic.com
            expirationSeconds: 600
            path: token
```

Mount that volume at its own path, such as `/var/run/secrets/anthropic.com`, and set `ANTHROPIC_IDENTITY_TOKEN_FILE` to the `token` file inside it. Decoded, the new token should list `https://api.anthropic.com` under `aud`.